Nine Claude models are named as able to write up to 300k output tokens in a batch: Haiku 5.5, three Sonnet versions (5.5, 5 and 4.6) and five Opus versions (5.5, 5, 4.8, 4.7 and 4.6). A developer looking for Claude Fable 5 among them will not find it, and its stated ceiling is the 128K-token synchronous Messages API limit. For the nine listed models, the longer output comes from the Message Batches API with the beta header `output-300k-2026-03-24`.